**Q: Writing a migration runbook for self-hosted Claude Managed Agents. Which regressions won't show up as errors when the inference provider changes?**

Put three checks in the runbook, because each of these changes existing agents silently:

1. **Web tools.** If the new provider doesn't support `web_search` or `web_fetch`, agents run without that tool, and their definitions still list it.
2. **Region pins.** Once you leave `anthropic`, an agent's `inference_geo` value, which pins where inference runs, is still displayed, but the server ignores it with no warning. Confirm beforehand that the new provider runs in that region.
3. **Fast mode.** Agents with `speed` set to `"fast"` run at standard speed if the server stops accepting fast mode for their model.

An agent's stored definition looks the same in these cases, so reading it won't reveal the change.